**Resource URI contains non-ASCII characters. What goes in `Mcp-Name`?**

Send the Base64 of its UTF-8 form between the sentinel markers `=?base64?` and `?=`:

```text
Mcp-Name: =?base64?{Base64EncodedValue}?=
```

In MCP's Streamable HTTP transport (protocol version 2026-07-28), `Mcp-Name` mirrors `params.name` or `params.uri` on `tools/call`, `resources/read` and `prompts/get` requests. It follows the same encoding rule as the `Mcp-Param-{Name}` headers that carry tool parameters. The rule is needed because tool and prompt names are only SHOULD-constrained to header-safe characters, so a client can meet a name outside the safe set. Any such name or resource URI is carried encoded, while a safe one is sent as is, for example `Mcp-Name: get_weather`.